Correlation IDs can be part of the OpenTelemetry trace context that a Model Context Protocol (MCP) implementation sends in the `_meta` field. For that reason, an implementation that propagates trace context should handle it according to the existing data-handling guidance that suits its own environment. This advice appears under the security implications of SEP-414, an MCP proposal dated 2025-04-25 that has reached Final status.